Claude in Excel adds columns and formatting from a description, including status indicators, legends and new calculations. An example prompt for a contract workbook is: "Add a check mark column showing testing status for each contract. Use ✓ for tested, IP for in progress, and NP for not yet started. Add a legend at the bottom." Claude builds the column and legend as described.